**`error.details.error_code` in Get Bundle Repositories errors**

`error.details.error_code` is the field in the response body that carries the specific error code from Get Bundle Repositories, the beta Claude API endpoint that lists a Claude Tag Bundle's GitHub repositories. One of its possible values is `api_key_scope_missing`, which comes with HTTP status 403. The endpoint's specific codes are not its only failures, because any method can also return the Claude API's general HTTP errors.